Rankings, keywords, backlinks and competitor data held in Serpstat, SE Ranking, Ahrefs or Semrush can be read from Claude by way of Windsor.ai. So can Bing Webmaster Tools search performance and PageSpeed Insights data. In the Claude marketplace plugin Windsor.ai for Organic Traffic, this search engine optimization (SEO) and webmaster material is handled by the `seo-tools` skill.